MCP server support is the way to extend Claude Code, Anthropic's terminal-based coding assistant, with more tools. MCP (Model Context Protocol) is an open standard, and connecting an MCP server gives Claude Code additional tools. Those can be specialized tools for databases, for APIs or for any other services that the developer works with, added to the file, terminal and web tools that Claude Code already has.